# Measuring Claude Code plugins across a whole organization

Claude Code records plugin usage on each person's machine, so an administrator who wants a fleet-wide picture needs a source that spans them all. An organization willing to configure an exporter can have Claude Code send data to its own backend in the form of OpenTelemetry events. An organization on the Enterprise plan can skip the exporter and read from Anthropic's records through the Analytics API. Either route serves an administrator measuring plugins across every machine.